The `external_storage` object is what the Admin API returns when you register a bucket for customer-owned storage in Enterprise Frontier Safeguards (beta). Later setup steps use its `id`, and its `status.type` starts as `pending_configuration`. In this Google Cloud example, `user_profile_id` and `setup_template_version` are null.

```json
{
  "type": "external_storage",
  "id": "estrg_01SDCCSbTxrXDpWc1phhtcfK",
  "display_name": "Claude retention",
  "user_profile_id": null,
  "provider_config": {
    "type": "gcp",
    "project_number": "123456789012",
    "bucket_name": "acme-claude-retention",
    "region": "us-east5"
  },
  "status": {
    "type": "pending_configuration"
  },
  "setup_template_version": null,
  "created_at": "2026-10-08T17:00:00Z",
  "updated_at": "2026-10-08T17:00:00Z"
}
```